**Questions and answers: e-signature work in the Proposal & eSign Proposals plugin**

*Who makes the plugin, and where is it listed?*
Automations.app makes it. It appears in the Claude marketplace under the title "Proposal & eSign Proposals - Automations.app".

*What does the Verified label on the listing mean?*
Verified is the plugin's developer tier. The marketplace explains the tier this way: "Verified plugins come from developers whose identity Anthropic has verified."

*What is the plugin for overall?*
By its listing's account, it covers writing business and marketing proposals, drafting contracts and client documents, and getting them ready for e-signature.

*Which component handles signing?*
That is `esign-proposals-and-documents`. It prepares three kinds of material for e-sign (electronic signature): proposals, contracts and documents.

*What does it plan before anyone signs?*
The listing names two things. One is signer order, the sequence in which people sign. The other is signature fields, the places in the document where signatures go.

*Does it do anything once a document is signed?*
Yes. The plugin's summary says that it reviews signed PDFs, and the component's description phrases the same task as reviewing "signed PDF evidence".

*What does the listing say about eIDAS?*
It mentions eIDAS twice, both times with the verb "identify". The plugin's summary says that it identifies when eIDAS requirements need a closer look, and the description of `esign-proposals-and-documents` says that the component identifies eIDAS questions.